Turning a bearer-token string into a Go client for Claude on Amazon Bedrock takes three steps. First the string is wrapped in a provider. Next the provider and a `Region` are set on an `aws.Config` from `github.com/aws/aws-sdk-go-v2/aws`. Finally the config is passed to `anthropic.NewClient`. The token authenticates in place of AWS credentials.

```go
provider := bedrock.NewStaticBearerTokenProvider("your-bearer-token")
cfg := aws.Config{Region: "us-west-2", BearerAuthTokenProvider: provider}
client := anthropic.NewClient(bedrock.WithConfig(cfg))
```

Both `bedrock.NewStaticBearerTokenProvider` and `bedrock.WithConfig` come from the Anthropic Go SDK package `github.com/anthropics/anthropic-sdk-go/bedrock`.